**Design note: splitting a repository assistant into subagents (Claude Agent SDK)**

**Context.** Our assistant, built on the Claude Agent SDK, answers questions about a repository, helps with database migrations and reviews documentation. One agent currently does all three jobs. We propose moving each job to a subagent, a separate agent instance that the main agent spawns for a focused subtask.

**`research-assistant`.** Answering a question can mean reading many files, and today that content fills the main conversation. A subagent can explore dozens of files while none of them accumulate in the parent's context. The main agent receives a concise summary in place of everything the subagent read.

**`database-migration`.** The main agent's instructions now include long passages about SQL that most requests never need. Because every subagent can have a system prompt tailored with its own expertise, best practices and constraints, we will move the SQL best practices, rollback strategies and data integrity checks into this subagent's prompt. That removes noise from the main agent's instructions and keeps the detail where it is used.

**`doc-reviewer`.** This job should read documentation and comment on it, never edit it. Subagents can be restricted to specific tools, which reduces the risk of unintended actions. With access to Read and Grep only, `doc-reviewer` can analyze the documentation files but cannot accidentally modify them.

**How we define them.** All three will be declared in code through the `agents` parameter of the `query()` options. Programmatic definition is the recommended approach for SDK applications, so we are choosing it over markdown files and over depending on the built-in `general-purpose` subagent.